**Same relay code for Opus and Sonnet?**

*My coding agent lets people type while tools run. I support Claude Opus 5.6 and Claude Sonnet 5.5 on the Messages API. Can one code path deliver those follow-ups?*

You need two. On Claude Opus 5.6, add a mid-conversation system message after the `user` message holding the tool results, and the turn continues without a restart:

```json
{
  "role": "system",
  "content": "The user sent the following message while you were working: also update the changelog before you finish."
}
```

Claude Sonnet 5.5 and Claude Haiku 5.5 are excluded from this pattern, since they might treat a system message right after a tool result as untrusted text and ignore it. For them, append the user's words as a `text` block after the last `tool_result` in the same `user` message. Relay through the system role only what the conversation's own end user typed.